While reading a pull request on the Anthropic SDK for Rust, a backend engineer named Daniel sees one participant repeatedly insult another. He is only a bystander, and he is unsure whether he may raise it, whom to tell, and whether the matter would be aired in public.

The Code of Conduct in the anthropics/anthropic-sdk-rust GitHub repository covers his case, since its reporting rule addresses anyone who experiences or witnesses unacceptable behavior. Being the target is not required. The contact it gives is an email address: opensource@anthropic.com.

On how a report is handled, the document states: "All reports will be reviewed promptly and confidentially." Daniel therefore writes to opensource@anthropic.com about the insults he saw. The person who was insulted can use the same address, because the one contact serves both those who experience the behavior and those who witness it.